Comparing versions of a file side by side before deciding to keep Claude's revisions is possible when the file is a Box file. The user opens it next to the Claude chat, requests the revision, and looks over the versions before accepting the changes. This workflow belongs to the Box interactive connector, one of the tools Anthropic listed as available in Claude on November 10, 2026.